**Q: Honest worry from a newcomer: does having Access Transparency on mean Anthropic employees get extra permission to read our Claude prompts, since it's all logged anyway?**

Permissions don't move in either direction. Access Transparency is a recording mechanism: it writes an event to your Compliance API Activity Feed when Anthropic personnel view your covered content. It grants no new access, and it also blocks none. The purposes for which personnel may access your content are set by your agreement with Anthropic and by the [Usage Policies](https://www.anthropic.com/legal/aup). Those purposes are identical for an organization with Access Transparency enabled and for one without it. To learn when access is allowed, read those two documents; to learn when it happened, read the feed.